**Q: Ever since our company started managing Claude from the Enterprise Admin Console, I get asked to log in again when I move from Excel to PowerPoint. Why?**

Claude for M365 stores that kind of sign-in differently. Where Office provides storage for the add-in, the add-in normally writes a second copy of the sign-in there, and it reads that copy back when the browser copy is missing.

A Claude account sign-in to an organization that manages the add-in from the Enterprise Admin Console is the exception. The add-in keeps that sign-in only in local storage, with no second copy. As a result, members of such an organization can be asked to log in again in another Office app.